Showing a participant's video and showing their shared screen take separate paths in the Zoom Video SDK for Windows. To display video, an app works with an `IZoomVideoSDKUser*`, calls `user->GetVideoCanvas()`, and subscribes when `onUserVideoStatusChanged` fires. Displaying a shared screen happens at a different moment, in `onUserShareStatusChanged`, and it relies on a different object: the pointer delivered by that callback, of type `IZoomVideoSDKShareAction*`.